`betas` is an optional List of String argument on the `anthropic_beta_bedrock_memory_stores` data source of the Anthropic Terraform provider (public beta). Its values are sent in the `anthropic-beta` header. They are additions: `managed-agents-2026-04-01` is always sent, and the provider's own `betas` are sent too, so the list on the data source only adds to those.

```hcl
variable "extra_betas" {
  type = list(string)
}

data "anthropic_beta_bedrock_memory_stores" "example" {
  betas = var.extra_betas
}
```